**A PHP stream that ends quietly may be incomplete**

Finishing a loop over a Claude API stream without an exception doesn't prove that the whole response arrived. In the PHP SDK, a server that closes the connection in mid-stream ends the stream silently. Other drops can surface as an exception from the underlying HTTP client, and with Guzzle 7 a connection reset appears as `\RuntimeException`. Because the silent case leaves nothing to catch, track the events you receive and treat the response as cut short unless `message_stop` was among them.